The support director at a software company has always wanted her team to contact customers before problems arise and to keep documentation continuously current, but there were never enough hours to justify it. The 2026 State of AI Agents Report on claude.com predicts that this kind of work becomes possible as organizations mature their agent deployments.

Its reasoning is that efficiency gains and cost savings create room for entirely new categories of work that weren't economically viable before. It names comprehensive competitive analysis, continuous documentation and proactive customer outreach as examples, two of which are on her wish list. The report goes further and forecasts that the organizations capturing the most value in 2026 will be pursuing opportunities that exist only because of compounding efficiency gains.